**Adapting the quoting example to a tool named `search_news`**

Suppose an application on Claude Fable 5.1 retrieves articles through its own tool, `search_news`, and wants the model to treat bracketed lines in a prompt example as templated tool output instead of text to emit. The developer copies Anthropic's `<example>` block on quoting sources, with its `<user>`, `<response>` and `<rationale>` tags, into the system prompt and edits the top of the response:

```text
[search_news: Harbor Bridge closure Riverton Ledger]
[search_news: Harbor Bridge closure Coast Dispatch]
```

These two lines replace the original `[web_search: ...]` pair, which should always be swapped for the application's real tool name.